**Q: Our approvers can take hours to respond. With Claude Managed Agents, am I stuck holding a connection open the whole time a session waits on a person?**

No. The `session.status_idled` webhook pattern supports human-in-the-loop workflows in Claude Managed Agents without long-lived connections.

The Claude Cookbook's "Managed Agents tutorial: production setup" (April 2026) covers that pattern as part of an end-to-end production story. The same tutorial includes vault-backed credentials for MCP (Model Context Protocol), the `session.budget_reached` webhook, `inference_geo` pinning for data residency, and the resource lifecycle CRUD verbs (create, read, update, delete). Paul Yang is the author, and the Cookbook lists it under Claude Managed Agents and Integrations.